`<config_dir>/credentials/<profile>.json` is the secret half of an Anthropic profile (a named configuration used by the Claude SDK and the `ant` CLI). It contains `version`, the cached `access_token`, and `expires_at`. For interactive sign-in it also contains a `refresh_token`. The SDK writes the file with mode `0600`. Its counterpart under `configs/` is the non-secret file, and that is the one meant for committing or building into an image.